**What a valuation football field chart needs as input**

To compare price-per-share ranges across valuation methods, a football field chart needs a label, a low and a high for each method, plus a current price and a target price. Anthropic's `anthropics/financial-services` repository sets these up in Task 4 (Chart Generation) of the equity-research plugin's initiating-coverage skill, taking them from the Task 3 valuation. Its three example methods are DCF (discounted cash flow) Analysis, Trading Comps (NTM, next twelve months) and Precedent Transactions. The low and high lists line up by position, so in the sample data DCF Analysis runs from 48 to 62.

```python
valuation_low = [48, 45, 52]
valuation_high = [62, 57, 66]
current_price = 50
target_price = 55
```